**I fired off installation-setting updates for one plugin across a dozen RBAC Groups in parallel, and a few came back 503. Did something break, and can I just resend them?**

Nothing broke, and resending is safe. When several Set Plugin Installation Setting writes (`POST /v1/organizations/plugins/{plugin_id}/installation_settings/{target}`, in the Claude Enterprise Plugins API) for the same Plugin arrive at once, the server processes them one after another and may reply to some with `503` rather than applying them. Those `503` responses include the header `x-should-retry: true`. Wait a second or two, then send each failed write again. Going forward, send a given Plugin's installation-setting writes one at a time instead of in parallel.